A spend category that reads "Cost code" inside Claude appears as `cost_code` in CSV files and in the beta APIs. The friendlier form is only how Claude displays it; the underlying identifier is the project tag name that an Owner typed after clicking "Create tag." In Claude Enterprise that name has to be lowercase and free of spaces. Renaming isn't possible afterward, so the Owner should settle on the exact name before creating the tag.